**Porting guide: moving a backup test from Docker Compose to Kubernetes**

Operators who know how to test a self-hosted Claude Managed Agents backup on Docker Compose keep the core of the procedure on Kubernetes. On both platforms, `age -d -i cma-backup.agekey cma_server-<old-version>.dump.age` decrypts the backup, with your own backup key and backup paths in place of the two file names. Its output goes to `pg_restore` with `--no-owner --exit-on-error`, and the target is a second database whose name ends in `_restored`. No server is ever started on that database, because it would rerun unfinished turns, call your inference provider and MCP servers, and could delete Files API files.

Four habits change.

**Names.** On Compose you leave `$POSTGRES_USER` and `$POSTGRES_DB` untouched, since the `postgres` container supplies them. On Kubernetes you look up `<database>` and `<role>` in the connection string at `migrate.database.url` in the server values file, or at `database.url` when the first isn't set.

**Creation.** The Compose command creates the database itself. Kubernetes has a separate step, run by a database administrator on the `postgres` database:

```sql
CREATE DATABASE <database>_restored OWNER <role>;
```

**Retries.** After fixing the cause of an error on Compose, you rerun the command, which starts with `DROP DATABASE IF EXISTS ${POSTGRES_DB}_restored`. On Kubernetes you drop the database yourself and then repeat creation and loading.

**Cleanup.** The Compose command was:

```bash
docker compose exec -T postgres sh -c 'psql -U "$POSTGRES_USER" -d postgres -c "DROP DATABASE ${POSTGRES_DB}_restored"'
```

Its Kubernetes counterpart, which also serves for retries, is run by the database administrator:

```sql
DROP DATABASE <database>_restored;
```